Modders of a strategy game ask a Q&A bot single questions, and most are quick. A few, like "which scripts touch unit morale?", need thirty files read, which swamps the agent's context.

On Claude Managed Agents (beta), a one-question-at-a-time agent may delegate that reading to copies of itself. The roster's only entry is `{"type": "self"}`, workflows are disabled, and the `system` prompt has no sentence about starting a workflow run. In Python:

```python
agent = client.beta.agents.create(
    name="Modding helper",
    model="claude-opus-5-6",
    system="Answer each question yourself. When one needs many files read, delegate the reading to copies of yourself and combine their reports.",
    multiagent={"type": "multiagent_20261001",
                "subagents": {"type": "enabled", "predefined_agents": [{"type": "self"}]},
                "workflows": {"type": "disabled"}},
)
```

The copies read independent files; they do not re-solve or grade the answer. Only a question that spans hundreds of documents keeps workflows on.